**What a `tool.call` `.catch` handler does in Claude Code**

A `.catch` handler on a Claude Code mod's `tool.call` guard is called with the same event whenever the guard throws or times out. Its effect depends on whether the guard had called `next`, which passes the call down the chain. If it hadn't and the handler returns a `deny`, the command is not run, and Claude reads the `deny` text. If it had, calling `next(e)` inside the handler resolves to the result the guard's call already produced; the command isn't repeated, and Claude reads that result.